**Working out which operating system a slash command runs on**

To make a marketplace slash command for Claude Code work across platforms, the command can first identify where it is running. One way is a shell `case` statement over `$(uname)` with four branches, placed in a command whose frontmatter allows Bash:

```markdown
---
description: Cross-platform command
allowed-tools: Bash(*)
---

case "$(uname)" in
  Darwin*)  PLATFORM="macOS" ;;
  Linux*)   PLATFORM="Linux" ;;
  MINGW*|MSYS*|CYGWIN*) PLATFORM="Windows" ;;
  *)        PLATFORM="Unknown" ;;
esac
```

Three patterns share the Windows branch, and unmatched values become Unknown. This technique appears under cross-platform considerations in `marketplace-considerations.md`, a reference of the command-development skill in anthropics/claude-plugins-official.